Suppose a customer runs out of credits and its Claude requests in a platform's app start being refused. Keeping the feature available is possible: the platform resends the request at its own expense, as platform-paid, and lets the customer know how long that coverage lasts. Pausing the feature until the customer resolves the problem is also allowed. Anthropic's linked billing beta gives the platform the choice between these two responses.